# Worked example: adding SCIM to a Claude for Government tenant that already has users

An agency has let staff create Claude for Government accounts by signing in, and now connects Microsoft Entra through SCIM, the protocol that syncs directory users and groups. The tenant administrator pastes the **SCIM base URL** into Entra's *Tenant URL* field (Okta calls it the *SCIM connector base URL*), clicks **Generate token**, and pastes the bearer token into *Secret Token*. No account is deleted beforehand, because connecting SCIM keeps existing accounts.

**Ana** signs in as `ana@example.gov`, and the directory sends that address. Her entry links to her account when a provisioning rule names her organization, or at the latest at her next sign-in once she is in an organization. For a directory-managed user like Ana, the email shown in Claude for Government follows the directory, and the sign-in token's email is ignored. A deactivation in Entra reaches her account once it is linked.

**Ben** has left the agency. His account is still active and isn't linked, so the directory's request to deactivate him is refused with a 409 error. A request to delete him or change his email address would be refused the same way. For someone who has left, an Owner deactivates the account, and the directory then resends the request. For a current employee, the directory resends it once the account is linked.

**Chen** signs in as `chen@example.gov`, but the directory sends `c.chen@example.gov` as the primary SCIM email in a new entry. Once a provisioning rule places that entry, a second account exists, and deactivating Chen in the directory doesn't reach the account Chen uses. The administrator avoids this by having the provider send each person's sign-in address as the primary SCIM email.